**Substituted objects that don't show up in the new checkout**

Ingrid looks after an old repository where `git replace` swaps certain objects for corrected ones. In a session started with `claude --worktree`, the files show the uncorrected content. She exported a different value for `GIT_NO_REPLACE_OBJECTS` and tried again, with no change.

That result is expected. A worktree (a separate working directory sharing the repository's history) that Claude Code creates holds the original objects' content, not the replacements named by `refs/replace/` entries. Claude Code runs the git commands that check out the files with `GIT_NO_REPLACE_OBJECTS=1`, and it ignores whatever value she exported for that variable.

To work with the replaced content, Ingrid creates the worktree herself and starts Claude Code inside it:

```bash
git worktree add ../project-feature-a -b feature-a
cd ../project-feature-a
claude
```